**Q: Each SQL migration that Claude writes for us gets run through a test suite before merge. Should I just pin one effort setting for the whole queue?**

You have a cheaper option, because your outcomes are checkable. The effort parameter on the Claude API controls how much thinking, tool calling, and self-verification the model does. Instead of one fixed level, send every task at a low setting, then re-run only the ones your tests reject at a higher setting.

Two conditions apply. Your tests must be a trustworthy failure signal: if they pass bad work, those failures are never retried and slip through. Also, each first-pass failure takes two runs' worth of wall-clock time, so you pay for the saving in latency on those tasks.